**Q: We don't have a handbook or local court rules ready to upload yet. My understanding is that the legal-clinic plugin still works without them, just more generically. Correct?**

That's right. In the legal-clinic plugin from Anthropic's claude-for-legal repository, each missing document affects a particular command. With no clinic handbook, `/ramp`, the student onboarding command, stays thin: it covers the commands but leaves out your clinic's specific procedures. With no local court rules, `/draft`, which produces first drafts of documents, formats them using state defaults. The cold-start-interview skill tells Claude to note these gaps to the professor after setup and to say that the local rules should be uploaded when you have them.